At a university makerspace, an agent prepares 3D print jobs, and the final step requires typing a firmware command into a terminal window. The lab technician wonders whether leaving that window open on the agent's desktop is acceptable.

For the computer toolset, in beta in the Claude Python and TypeScript SDKs, the starting rule is to keep terminals, run dialogs, and launchers off the desktop unless the task needs one. Once such a window has keyboard focus, the `type`, `key`, and `hold_key` tools run whatever Claude types, and a click can start a program.

This task does need the terminal, so two precautions apply. A person should be asked before keyboard input and before clicks, which the technician arranges through the `confirm` callable, the approval function passed to the desktop driver. The desktop should also be isolated so that a command can reach no further than the print task needs.